**How to write an audio event listener for the Zoom Windows Meeting SDK**

These steps follow the `AudioEventListener` example in the Windows Meeting SDK architecture guide of the Zoom plugin for Claude.

1. Create `AudioEventListener.h`. The example includes four headers in this order, then opens the SDK namespace:

```cpp
#pragma once
#include <windows.h>
#include <cstdint>
#include <meeting_service_components/meeting_audio_interface.h>
#include <iostream>

using namespace ZOOM_SDK_NAMESPACE;
```

2. Derive the class from `IMeetingAudioCtrlEvent`, the SDK's audio listener interface. Every pure virtual method of that interface needs an implementation. The example shows four overrides and marks the remaining required methods with a comment:

```cpp
class AudioEventListener : public IMeetingAudioCtrlEvent {
public:
    void onUserAudioStatusChange(IList<IUserAudioStatus*>* lstAudioStatusChange) override;
    void onUserActiveAudioChange(IList<unsigned int>* plstActiveAudioUser) override;
    void onHostRequestStartAudio(IRequestStartAudioHandler* handler) override;
    void onMuteOnEntryStatusChange(bool bEnabled) override;
    // ... implement all other required methods
};
```

3. In `AudioEventListener.cpp`, handle status changes. Return at once if the list pointer is null. Otherwise walk the list with `GetCount()` and `GetItem(i)`, and read each `IUserAudioStatus` entry with `GetUserId()` and `GetStatus()`, the latter giving an `AudioStatus` value:

```cpp
if (!lstAudioStatusChange) return;

int count = lstAudioStatusChange->GetCount();
for (int i = 0; i < count; i++) {
    IUserAudioStatus* audioStatus = lstAudioStatusChange->GetItem(i);
    unsigned int userId = audioStatus->GetUserId();
    AudioStatus status = audioStatus->GetStatus();
}
```

4. Handle active speakers in `onUserActiveAudioChange`. Its argument is an `IList<unsigned int>*` of the users whose audio is active. The example null-checks the pointer the same way and prints the list's `GetCount()` as the number of active speakers:

```cpp
if (!plstActiveAudioUser) return;

int count = plstActiveAudioUser->GetCount();
std::cout << "[AUDIO] Active speakers: " << count << std::endl;
```